**Retrying bad tool calls works, but I'd rather Claude got them right to begin with. Where do I start?**

Start with what Claude knows about the tool. On the Claude API, an invalid tool call usually means Claude had too little information to use the tool, and two measures address it.

First, while you're developing, expand the `description` values in your tool definitions with more detail. Second, enable strict tool use by adding `"strict": true` to the definition, which makes each completed call match the tool's `input_schema`:

```json
{
  "name": "get_weather",
  "description": "Get the current weather in a given location",
  "strict": true,
  "input_schema": {
    "type": "object",
    "properties": { "location": { "type": "string" } },
    "required": ["location"]
  }
}
```

The one-line description shown here is the kind worth lengthening.